A lab automation developer has an assistant launch simulations that run for twenty minutes. She plans to let the API tell her which jobs are outstanding and to cut off any that hang, so her design includes no job tracking.

That design needs changing for async tools on the Claude Messages API, where a slow call is first answered with a `tool_result` block marked `status: "running"` and finished later. The API holds no connection open during a wait, measures no timeout, and doesn't report which calls are running. It learns a call's state only by reading the conversation.

Four duties belong to her application: running the simulations, keeping track of the running calls, doing the waiting, and sending each result when it's ready. A limit on a hung job is therefore something her own code has to measure.